A game developer using Claude Code on Windows has old scripts that spell paths in odd ways, and he wants to know whether an `rm` written with those spellings is still caught.

Claude Code protects critical paths from `rm` and `rmdir`. On Windows these include drive roots and their top-level directories, such as `C:\` and `C:\Windows`. With Claude Code v2.1.292 or later, three more forms are recognized:

* The home directory's 8.3 short name, such as `C:\Users\LONGNA~1`, counts as the home directory.
* Spellings such as `\\?\C:\` and `\\localhost\C$` count as `C:\`.
* A path naming a volume by GUID instead of a drive letter counts, because it doesn't say which drive it's on and so could be a critical path:

```bash
rm -rf '\\?\Volume{GUID}\work\build'
```

If his installation is older than v2.1.292, he needs to update to get those three checks.